A backend developer named Ingrid is tired of explaining the same basics about her service: which runtime it needs, how to get a fresh checkout working, and how schema changes are supposed to be made. She wants these written once where her coding assistant's project notes live.

The sample project-level CLAUDE.md in Anthropic's guide "Scaling agentic coding across your organization" handles this under a heading called Development Environment:

```markdown
## Development Environment
- Use Node.js 18+ with nvm for version management
- Run `npm run setup` for initial environment configuration
- All database changes require migration files in `/migrations`
```

Three kinds of entry appear here: the runtime version together with the version manager, the command for initial environment setup, and a rule that every database change needs a migration file in a designated directory. The values belong to the guide's sample project, so Ingrid substitutes her own runtime, setup command and folder.